**`--exit-if-unused-min`**

`--exit-if-unused-min` makes a standby Claude Code self-hosted runner exit after the given number of minutes if it never takes a session. Standby runners are the ones the `spawn-runner` hook starts for pre-warming requests, ahead of any specific session:

```bash
--exit-if-unused-min 60
```

With `--min-idle` set, you get a replacement unless the standby was surplus, so pick a value well above your boot time. Self-hosted environments are in public beta on Team and Enterprise plans.